**Could a session just put an excluded path in `allowRead`, or point a junction at it, to get around a profile exclusion?**

It cannot. In Anthropic Sandbox Runtime on Windows (alpha), exclusions are paths kept out of the user-profile read grant, and `initialize()` rejects with `profile_exclusion_read_grant`, before granting anything, when a path the session would grant reaches one. The comparison covers both built-in and added exclusions recorded with the grant, and it is made after resolving links, junctions, short names and case. The `srt-win acl grant` command performs the same check on its own. One condition matters: when no profile grant is recorded, none of this applies, because nothing in the profile is readable by default in that state.